A sound engineer who captures online music lessons wants left and right channels from a Zoom session. His draft settings pair two channels with uncompressed samples, and he wants to check the combination before he runs it.

It needs changing, because Zoom RTMS supports stereo only with the Opus codec. The media-types reference in the Zoom plugin for Claude lists these audio options, each with its numeric code:

| Property | Options |
|---|---|
| Sample rate | 8kHz (0), 16kHz (1), 32kHz (2), 48kHz (3) |
| Codec | L16/PCM (1), G.711 (2), G.722 (3), Opus (4) |
| Channels | Mono (1), Stereo (2) |
| Data option | Mixed (1), Multi-stream (2) |
| Send rate | 20ms (recommended) |

To get stereo, he sets `channel: 2` together with `codec: 4` for Opus. If he keeps L16/PCM, or chooses G.711 or G.722, the channel setting has to be mono, `channel: 1`.